**Change ticket: request to remove access to a former EFS bucket**

*Request.* The Cloud Storage bucket setting for Enterprise Frontier Safeguards (EFS, in beta) on our Google Cloud Agent Platform project now points to a new bucket. Please revoke the access granted on the old one and delete it.

*Decision: on hold.*

*Reason.* Replacing a setting does not end Anthropic's need for the old resource, because data is already stored with it. The old bucket has to go on working in Google Cloud with the same access that we granted. This holds equally for a Cloud KMS key, and for a setting that was removed or turned off.

*Condition for reopening.* Retrieve the project's data controls and look for the bucket under `retired_buckets`. It appears there only once EFS has stopped using it for new data. The entry carries an `expires_at` time, and the bucket and its access remain until then. An old key follows the same path under `retired_keys`.

*Note for the PHP service owner.* The PHP SDK spells these fields `retiredBuckets`, `retiredKeys` and `expiresAt`. The Java SDK uses the same three spellings.

*Follow-up question from the requester.* Can the general EFS pages on storage settle this faster? Those other pages describe the Claude Console, and we run on Agent Platform. Questions about storage and keys go to our Anthropic account team, as do questions about Transcripts and Safety Cases.